**Q: I'm new to MCP and learn best from examples. What would my client send if it wants to know when the server's tools change and also when one config file gets updated?**

One `subscriptions/listen` request covers both in the Model Context Protocol (MCP) specification version 2026-07-28. The `_meta` object carries the protocol version, client info and client capabilities. The `notifications` filter sets `toolsListChanged` to `true` for tool-list changes and puts the file's URI in `resourceSubscriptions`:

```json
{
  "jsonrpc": "2.0",
  "id": 1,
  "method": "subscriptions/listen",
  "params": {
    "_meta": {
      "io.modelcontextprotocol/protocolVersion": "2026-07-28",
      "io.modelcontextprotocol/clientInfo": {
        "name": "ExampleClient",
        "version": "1.0.0"
      },
      "io.modelcontextprotocol/clientCapabilities": {}
    },
    "notifications": {
      "toolsListChanged": true,
      "resourceSubscriptions": ["file:///project/config.json"]
    }
  }
}
```